**I'm planning the teardown of a team's Claude federation setup. How do I get Terraform to remove the rule, issuer and service account in the right order?**

Wire them together by reference. The Claude API can't archive an issuer or a service account while a federation rule that isn't archived still refers to it, so the rule has to go first. With Anthropic's Terraform provider, set `issuer_id` and `target.service_account.service_account_id` inside `anthropic_federation_rule` to resource references, not literal strings:

```hcl
issuer_id = anthropic_federation_issuer.github.id
target = {
  service_account = { service_account_id = anthropic_service_account.ci.id }
}
```

Written that way, Terraform destroys the rule before the issuer or the service account. If your configuration has pasted ID strings in either place, swap them for references like these.